Drafting clinical trial protocols for a new medical device or investigational drug from Claude Code takes two commands to set up the sample skill. Begin by adding the marketplace:

```
/plugin marketplace add anthropics/life-sciences
```

Then run the install command:

```
/plugin install clinical-trial-protocol@life-sciences
```

Together, these commands give Claude Code the Clinical Trial Protocol Draft Generation skill, a starting point that users customize for their own use cases.